The helpdesk app at an architecture firm has a dropdown where staff pick the Claude access they want to request. A developer maintains the options by hand, and the list drifts whenever an administrator adds a role in claude.ai.

For a Claude Enterprise organization, the Admin API endpoint `GET /v1/organizations/rbac_roles` can fill the dropdown. It returns the organization's custom roles, which are named permission sets, and requires the `read:members` scope. With the Python SDK:

```python
client = anthropic.Anthropic()

roles = client.beta.organization.rbac_roles.list(limit=20)

for role in roles:
    print(f"{role.id}: {role.display_name}")
```

The JSON response holds a `data` array of objects of type `rbac_role`. Each has `id`, `display_name`, `created_at` and `updated_at`. Next to `data` sit the paging fields `has_more` and `next_page`. The app can show `display_name` and save `id` with the request.